Sales staff at an energy supplier use Claude Enterprise, and a data team builds on Claude Platform. The security manager can describe neither setup fully, and he cannot connect what he does see to the accounts and settings in the company's other systems.

Valence Security's integration with the Claude Compliance API spans both products. It gives security teams visibility into how Claude Enterprise and Claude Platform are used, including users, agents, MCP servers, connectors, and tools. Valence correlates this activity with identities and configurations across the rest of the environment, which helps teams detect risky behavior and remediate exposure.

One limit applies: for Claude Platform, the Compliance API supplies activity feed events, not prompts or model responses. For Claude Enterprise, the Primary Owner enables the API under Organization settings > API and an access key is created there. The Valence Security setup guide explains the connection.